`org_magic_link_second_factor_toggled` appears in the results of `GET /v1/compliance/activities`, the Claude Compliance API endpoint that lists a tenant's compliance activities. The activity records that an organization's magic link second factor was toggled. Its boolean `enabled` field describes the state after the change: `true` means that members signing in with SSO must also complete a magic link as a second factor, and `false` means that they do not have to.